**Comment mode is on. How do I pick what the comment attaches to using only keys?**

Use Tab to step through the candidates, then Return on Mac (Enter on Windows) to choose one. What Tab visits depends on the artifact. A Claude Slides deck offers the slide first and then each object on that slide. A Claude Design design offers each artboard in turn. Once you press Return, the "Add a comment" box opens with focus already inside, so you can start typing immediately. The same Return key does the choosing when you use a screen reader. Comment mode is the state you turn on from the "Comment" button in the artifact panel's header, and it exists for decks and designs, not for Claude Docs.